Amazon Bedrock has its own linking route for Enterprise Frontier Safeguards (EFS) and zero data retention (ZDR): the link between your AWS account and your Anthropic organization starts from AWS. What you follow depends on the goal.

- EFS: follow "Enterprise Frontier Safeguards on Amazon Bedrock".
- ZDR for your end customers: follow "Set up ZDR for your end customers".
- ZDR for your company's own use: ask your Anthropic account team how to start.